`"type": "overloaded_error"`, nested under the `error` key of a server-sent event, is how a streamed Claude Messages API response reports overload. The API might send it during periods of high usage, inside the event stream itself:

```sse
event: error
data: {"type": "error", "error": {"type": "overloaded_error", "message": "Overloaded"}}
```

The outer `type` matches the SSE event name, `error`, and the inner object holds the error type and the message `Overloaded`. Without streaming, the same condition would normally correspond to an HTTP 529. Code that uses an Anthropic SDK gets an error from the ended stream in place of this event.